# Headstart: An AI-Native Software Firm Built Around Claude

Headstart is a software development company that describes itself as AI-native. Anthropic's Claude Platform customer case study on the company reports that it uses Claude to deliver enterprise software projects in weeks instead of months.

The company dates from December 2022, when Nicole Hedley founded it. Hedley, an experienced engineer, had recognized a mismatch: the incentives and timelines of traditional software development did not line up with what AI had newly made possible. Headstart's work is helping companies implement AI effectively so that their development process moves faster. Hedley described the early period this way: "I started it by taking on projects I knew I could complete. And then all of a sudden, I could complete a lot more."

Claude is not the only model Headstart uses. The company works with multiple AI models, but Claude is its default for most coding tasks. The release of Claude 3.5 Sonnet settled that preference. After it came out, Headstart went all-in on Claude, drawn by what the case study calls its superior performance and user experience. "When Sonnet 3.5 launched, I once again defaulted to it," Hedley said.

The faster pace also shaped how the company charges for its work. According to the case study, the speed Headstart gains from Claude allows it to operate on a flat-fee model in place of hourly billing, and the efficiency gains are passed on to clients.